`SubagentStartHookInput` is the input for the `SubagentStart` hook event in the TypeScript Agent SDK. It declares `agent_id` and `agent_type` as required strings. `BaseHookInput`, the base type that all hook inputs extend, lists those same two fields as optional (`agent_id?: string` and `agent_type?: string`), so this event's type is stricter than the base.

```typescript
type SubagentStartHookInput = BaseHookInput & {
  hook_event_name: "SubagentStart";
  agent_id: string;
  agent_type: string;
};
```